# Decision Guide: Which File to Use in the Long-Horizon Coding Agent Demo

This guide covers Anthropic's Long-Horizon Coding Agent Demo (`anthropics/riv2025-long-horizon-coding-agent-demo`), an archived, unmaintained repository from AWS re:Invent 2025. Each project in it is identified by the variable `PROJECT_NAME` and has a directory at `prompts/{PROJECT_NAME}/`.

**To define what one project is:** write `prompts/{PROJECT_NAME}/BUILD_PLAN.md`. This full specification is mandatory and is loaded as the build plan.

**To show the agent a sample test:** add `EXAMPLE_TEST.txt` to the project directory. The file is optional and is loaded as test guidance.

**To give debugging tips for a single project:** add the optional `DEBUGGING_GUIDE.md` in that same directory, where it is loaded for debugging context.

**To reach every project:** use the shared files. Regardless of `PROJECT_NAME`, `prompts/system_prompt.txt` and `prompts/DEBUGGING_GUIDE.md` are always loaded.

**To look into the interface:** read `prompts/FRONTEND_AESTHETICS_GUIDE.md` for UI design guidance and `frontend-scaffold-template/` for the React, Vite and Tailwind scaffold.

**To look into AWS resources:** open `infrastructure/`, the CDK stack for ECR, S3, CloudFront and IAM.

**To find a management command:** check the `Makefile`, which holds all of them.

**To change a setting:** put the variable in the `Makefile` or the environment, or override it on the command line, as here with the placeholder name `myapp`:

```bash
make launch PROJECT_NAME=myapp SESSION_DURATION_HOURS=2.0 DEFAULT_MODEL=us.anthropic.claude-opus-4-6-v1
```

To confirm what is currently set, run `make show-config`.